Answering a call is pointless when its thread can't take input or when the server is going to close the call anyway. A client reconnecting to a Claude Managed Agents session with async tools (beta, header `managed-agents-2026-04-01`) removes both kinds. The first kind comes from a `terminated` thread. The second comes from an idle thread whose latest `session.thread_status_idle` event has `retries_exhausted`; those calls close on the thread's next run. To tell which thread an idle event belongs to, match on `session_thread_id` (Java: `sessionThreadId`; PHP: `sessionThreadID`; C#, Go: `SessionThreadID`).